`/privacy-legal:dpa-review` reviews a DPA (data processing agreement) and automatically detects controller versus processor. It is part of the privacy-legal plugin in Anthropic's Claude for Legal repository. That plugin also has `/privacy-legal:dsar-response`, which walks through a DSAR (data subject access request) in the steps verify, locate and assess, and drafts the response. Output from either command is a draft for attorney review and is not legal advice.